Some problems in Claude Managed Agents (beta) show up on deployment and credential webhooks. If a run was scheduled but failed to start its session, watch `deployment_run.failed` and `deployment.paused`. If an OAuth credential for an MCP server cannot refresh, the webhook to watch is `vault_credential.refresh_failed`.

```
scheduled run fails to start a session:  deployment_run.failed, deployment.paused
MCP OAuth credential cannot refresh:     vault_credential.refresh_failed
```